**Q: As I understand it, `resourceDomains` in an MCP App's CSP only covers passive assets like fonts, so adding a few extra hosts there is harmless. Correct?**

That understanding is mistaken. In the `_meta.ui.csp` object of an MCP App's UI resource, `resourceDomains` also places every listed origin in the `script-src` and `style-src` directives of the content security policy. An origin that you allowlist because you want its font files is therefore permitted to serve scripts and stylesheets to your widget too.

Before adding an entry, ask whether you trust that origin to serve executable code, and leave it out if you don't. Matching Claude's theme calls for one entry, `https://assets.claude.ai`, which `applyHostFonts` needs to load Anthropic Sans. For third-party fonts, prefer bundling them into the widget over allowlisting a public CDN.